**Claude Desktop opens to an empty window that doesn't respond. What now?**

*So I launched the app this morning and got nothing, just a blank screen that ignores clicks. How do I even look for an update when I can't see anything?*

Begin by restarting the app. Next, check for updates and restart once the update is ready. The route depends on your platform:

* **macOS:** choose **Claude > Check for Updates…** in the menu bar.
* **Windows:** press the **Alt** key and pick **Help > Check for Updates…** in the menu. If you installed from the Microsoft Store, update through the Store.
* **Linux (beta):** update with apt.

If your organization has turned off auto-updates, **Check for Updates…** is hidden, and you'll need to ask your administrator for the update.